Mode reminders in an orchestration mode, a Claude API session switch for default fan-out to parallel subagents, are deliberately short. These mid-conversation system messages (on supporting models and platforms) flip the mode and point to the description of the Workflow tool, which launches the subagents and holds the heavyweight instructions. Anthropic's Python example defines two of them like this:

```python
MODE_REFRESH = "Orchestration mode is still on. Use the Workflow tool; see its standing consent section."
MODE_EXIT = (
    "Orchestration mode is off. The Workflow tool's standard opt-in rule applies again."
)
```